**Decision guide: when to lock down a Discord bot with `/discord:configure`**

The `/discord:configure` skill, part of the Discord plugin in Anthropic's claude-plugins-official repository, deals with two DM policies. Under `pairing`, a person who DMs the bot can trigger a code that the user approves. Under `allowlist`, a defined list sets who may reach the user. The skill names `allowlist` as the goal of every setup and regards `pairing` as a temporary means of capturing snowflakes (Discord user IDs) that the user doesn't know.

Claude is instructed to read out the allowlist and ask, "Is that everyone who should reach you through this bot?" The situation then decides the move.

| Situation | What the skill has Claude do |
|---|---|
| List is complete, policy is still `pairing` | Offer, without waiting to be asked, to run `/discord:access policy allowlist` so that nobody else can trigger pairing codes |
| People are missing | Have them DM the bot and approve each with `/discord:access pair <code>`, or collect IDs through Developer Mode (User Settings → Advanced, right-click, Copy User ID) and run `/discord:access allow <id>` |
| List is empty and the user hasn't paired | Tell the user to DM the bot first to capture their own ID |
| Policy is already `allowlist` | Confirm that this is the locked state, and point to Copy User ID as the clean path for additions, with no need to reopen pairing |

A user might object that Discord limits access anyway. The skill acknowledges that the shared-server requirement and the Public Bot toggle gate who can reach a bot, and holds that they are no substitute for locking the allowlist. Claude is told never to present `pairing` as the correct long-term choice and not to skip the lockdown offer.